**Seeing which threads a Managed Agents session contains**

A developer who holds the ID of a Managed Agents session and wants to see its threads places that ID, as a string, between `/v1/sessions/` and `/threads` and sends a `GET` request. The value fills the `session_id` path parameter, and the reply contains that session's threads. In the Claude API this beta operation, `GET /v1/sessions/{session_id}/threads`, is called List Session Threads.